Say Claude needs to call a ticketing service from Claude Tag, and the service demands an API key. Creating a domain entry (a Claude Tag Bundle rule that allows or blocks a host) is the wrong step here. Services that require a key or password call for a credential instead, and the requests it matches work without an allow entry for the host. The Claude Tag API that manages Bundles is in beta and limited to Claude Enterprise organizations.